Which device you use matters when checking OAuth sign-in for an MCP server reached through an MCP tunnel in Claude Enterprise. Part of the sign-in runs in your browser, which has to load the identity provider's sign-in URL. If that URL is available only on a corporate network, the device must be on that network. A public URL is the other permitted arrangement. This URL is the authorization endpoint, and the check has to run from a device able to reach it.